# Launch checklist: four conditions to verify on Claude Models on Google Cloud (Anthropic managed)

A successful "Hello, Claude" test proves that credentials and URL are right. The four items below depend on your organization or your traffic, so a small test may not reveal them. Skip an item when its condition does not describe your application.

**1. If you plan to call a Claude Mythos model, confirm access.** Availability is limited for `claude-mythos-5-2`, `claude-mythos-5-1` and `claude-mythos-5`. When your Anthropic organization lacks access to a requested model, Mythos or otherwise, the response is a 404 `not_found_error`. Send one request per model ID that the application uses, and read a 404 of this type as a possible access problem.

**2. If your organization has a zero data retention (ZDR) arrangement, check its coverage.** Before the first call to Claude Opus 5.6 (`claude-opus-5-6`) on Claude Models on Google Cloud (Anthropic managed), make sure the arrangement applies to that model.

**3. If inference must be US-only, inspect the requests.** Each one needs `inference_geo: "us"`. The client's location setting does not control where inference runs, so confirm that it is still `global` and that nobody changed it to get this effect.

**4. If you send large requests, test the largest.** Messages requests and Token Counting requests are subject to a lower size limit here than on the Claude API. Look up the limit under request size limits in the API overview and compare it with your biggest payload.

These parts need no rework, because they match the Claude API:

- the request body
- the response
- streaming
- the `anthropic-version` and `anthropic-beta` headers